A fresh signature per tool listing and per tool call does not mean one request per token. A self-hosted Claude Managed Agents server signs a new agent identity token (a JWT that names the agent) whenever it lists tools or calls one on an MCP server, yet completing that single operation may involve several requests carrying that same token. The receiving MCP server or gateway therefore has to allow for seeing a token again, which means accepting a repeated `jti`.